**Q: What's a "skill," in plain terms? I keep seeing the word and nobody defines it.**

A: The skill-creator skill in Anthropic's financial-services GitHub repository defines skills as modular, self-contained packages that extend Claude's capabilities by providing specialized knowledge, workflows and tools. It suggests thinking of them as "onboarding guides" for specific domains or tasks. In its account, a skill transforms Claude from a general-purpose agent into a specialized agent, one equipped with procedural knowledge that no model can fully possess. So a skill is a package built around a particular domain or task, and what it adds is the know-how for doing that work.